**Joining as an attendee compared with starting as host in the Zoom iOS Meeting SDK**

An iOS app built on the Zoom Meeting SDK can join a meeting or start one. The environment-variables reference in the partner-built Zoom plugin for Claude, published in Anthropic's GitHub repository anthropics/knowledge-work-plugins, shows which variables change between the two cases.

| Variable | Join as attendee | Start as host |
| --- | --- | --- |
| `ZOOM_MEETING_NUMBER` | Needed | Needed |
| `ZOOM_ROLE` | `0` | `1` |
| `ZOOM_ZAK` | Not listed for this case | Needed |
| `ZOOM_MEETING_PASSWORD` | Conditional | Conditional |

The meeting number is common to both cases. `ZOOM_MEETING_NUMBER` identifies the meeting, and a developer can find it in a Zoom invite, in the web portal or through the Meetings API.

A role is always required, but its value differs. `ZOOM_ROLE` is the signature role, and the app's business logic determines whether it is the attendee value `0` or the host value `1`.

Only the host start brings in an extra token. `ZOOM_ZAK`, described as the host authorization token, is marked "Host start" and comes from the Zoom REST API token flow.

The passcode is not tied to either action. `ZOOM_MEETING_PASSWORD` is marked simply "Conditional", with no further detail on the condition, and the Zoom invite details or the Meetings API supply its value.